**Q: Two models refused and a third answered my non-streaming Claude call. Why does `usage` look so small, and what if all three had refused?**

**A:** The `usage` field reflects only the last request. For non-streaming calls, the client-side refusal fallback middleware (beta) retries every refusal, whether or not it has a credit token. The message you receive begins with one `fallback` block per handover between models, which would be two in your case. Had the list run out, you would have received the last refusal unchanged.

PHP behaves differently. That SDK adds a `fallback` block only for a retry that carried a token, and it then fills `usage.iterations` as well.